**Parameters and pagination in the Claude Platform Admin API**

*I've read the Admin API guide and got authentication working. Now I need to page through results and know the exact response shapes. Where's that?*

Those details are in the Admin API reference, at `https://platform.claude.com/docs/en/api/admin.md`. The Admin API is Claude Platform's API for organization management, and its reference gives the endpoint parameters, the responses and the pagination. The guide you already read, at `https://platform.claude.com/docs/en/manage-claude/admin-api.md`, covers different ground: authentication, SDK and CLI usage, and managing members, invites and keys. When you write the paging loop or map response fields to your own types, work from the reference.